**The six acts of the Research Desk workshop**

Anthropic's Research Desk workshop for Claude Managed Agents runs in six acts, each tied to numbered TODO stubs that participants fill in. Act 1, Say hello, needs TODOs 1 and 2. Act 2, Staff the desk, needs TODOs 3 and 4, both in `src/lib/provision.ts`. Act 3, One company, done properly, needs TODO 5 in `src/lib/analysis.ts` and TODO 6 in `src/lib/sessions.ts`. Act 4, The desk's training manual, has no TODO: participants edit the skill and publish a version. Act 5, Talk to the head of research, needs TODO 7 in `src/lib/orchestrator.ts`. Act 6, The standing desk, has no TODO.